Closer adherence to standing instructions and better use of saved material when it is needed were two differences from earlier models that Anthropic described on July 16, 2026. Both were presented as the company's own findings, in an article about working in Claude Cowork, its agentic AI system for knowledge work. The model that Anthropic credited with these improvements was Claude Fable 5.